Claude's progress updates reach an app inside thinking blocks, one block per update, and those blocks arrive empty by default. A progress update is a short note that a supported model, such as Claude Opus 5.6, writes between tool calls. Since the note is not delivered as a text block, an interface that renders only text blocks can appear silent during tool use. On the Messages API, the blocks gain text when a request sets `thinking.display` to `"updates"` and sends the `thinking-display-updates-2026-08-18` beta.